`cleanupOldRecordings` is a function in the Zoom plugin's Recording Download Pipeline example. It queries the database for recordings archived more than 7 days ago whose `deleted_from_zoom` flag is still `false`. For each match it calls `deleteZoomRecording`, which removes the meeting's recordings from Zoom, and then sets the flag to `true`.

```javascript
async function cleanupOldRecordings() {
  const archivedRecordings = await db.recordings.findAll({
    where: {
      archived_at: { $lt: new Date(Date.now() - 7 * 24 * 60 * 60 * 1000) },
      deleted_from_zoom: false
    }
  });

  for (const recording of archivedRecordings) {
    await deleteZoomRecording(recording.meeting_uuid);
    await db.recordings.update(
      { deleted_from_zoom: true },
      { where: { meeting_uuid: recording.meeting_uuid }}
    );
  }
}
```